**An onboarding conversation about the `sub` claim in Google tokens**

A new engineer is writing her first Anthropic federation rule, the Workload Identity Federation (WIF) resource that decides which identity tokens can be exchanged for a Claude API access token. Her workload runs on Cloud Run.

**Priya:** Our workers run under several Google service accounts. Can I cover them all with `subject_prefix`, using the first digits of the ID followed by `*`?

**Marek:** No. The `sub` claim in a Google-signed identity token is the account's numeric unique ID, and it's opaque. There's no stable prefix that marks an account as ours.

**Priya:** What would the wildcard match, then?

**Marek:** Arbitrary service accounts, in any Google Cloud project at all. Each of them could get a federated Anthropic token through your rule. That is why `subject_prefix` is never used for Google tokens.

**Priya:** So what identifies the worker?

**Marek:** An exact match in `claims.sub`. Ask Google for the ID:

```bash
gcloud iam service-accounts describe inference-worker@my-project.iam.gserviceaccount.com --format='value(uniqueId)'
```

**Priya:** It printed `104892101234567890123`.

**Marek:** Copy every digit, not just the start. The rule's `match` block then reads:

```json
"match": {
  "audience": "https://api.anthropic.com",
  "claims": {
    "sub": "104892101234567890123",
    "email": "inference-worker@my-project.iam.gserviceaccount.com"
  }
}
```

**Priya:** The number is harder to read than the address. Why keep it?

**Marek:** Google never reuses a unique ID. If someone deletes the account and creates another with the same email, the pinned `sub` protects the rule, because the replacement carries a different number.